**Opening a user-picked project safely from TypeScript**

An application that starts a session in a folder a user picked may not want that folder's settings, hooks, or `.mcp.json` servers to load. With the TypeScript Agent SDK, the code below points `cwd` at the folder, logs each message, and avoids loading them:

```typescript
import { query } from "@anthropic-ai/claude-agent-sdk";

for await (const message of query({
  prompt: "What files are here?",
  options: { cwd: "/path/to/untrusted-project", settingSources: ["user"] },
})) {
  console.log(message);
}
```

The part doing the skipping is `settingSources: ["user"]`. The account's user-level hooks and MCP servers keep running, and the folder's files can still influence Claude.